# Anatomy of a Managed Agents session object on Amazon Bedrock

When a client calls `GET /anthropic/v1/sessions/{session_id}`, the beta Get Session (Amazon Bedrock) endpoint of the Claude API, the reply is a `BetaManagedAgentsBedrockSession`. This object stands for one Managed Agents session on Amazon Bedrock and is marked with `"type": "session"`.

The example 200 response has nineteen top-level fields, which are easier to learn in groups:

- **Identity and labels:** `id` (`sesn_011CZkZAtmR3yMPDzynEDxu7` in the example), `type`, `title` and `metadata`.
- **State and time:** `status` (`idle` in the example), `created_at`, `updated_at` and `archived_at`.
- **Configuration and surroundings:** `agent`, `environment_id`, `resources`, `resource_arn` and `working_directory` (`/mnt/workspace` in the example).
- **Identities:** `created_by` and `execution_identity`.
- **Measurement:** `usage`, `stats`, `budget` and `outcome_evaluations`.

The `agent` field is a whole object and not just a reference. In the example, it embeds the agent's configuration: an `id` that starts with `agent_`, then `name`, `description`, `system`, `model`, `tools`, `skills`, `mcp_servers`, `multiagent`, a `version`, and a `type` of `agent`.

One level further down, `model` is itself an object:

```json
"model": {
  "id": "us.anthropic.claude-sonnet-5-5",
  "effort": {
    "type": "low"
  },
  "inference_geo": "inference_geo",
  "speed": "standard"
}
```

The model identifier therefore sits at `agent.model.id`. Beside it, `effort` is a nested object whose `type` is `low`, `speed` is the plain string `standard`, and an `inference_geo` field completes the set.